**Capacity worksheet: disk, workers and waiting time**

Before adding scheduled deployments (agents that start at set times, with one new session per run) to a self-hosted Claude Managed Agents server, estimate three costs.

*Storage.* The server leaves the sessions of finished runs unarchived. On Kubernetes, each of those sessions holds a volume whose size comes from `sandbox.workspace.size`, which is 10 GiB unless you change it. Multiply runs per day by that size:

| Schedule | Runs per day | Daily growth at 10 GiB |
| --- | --- | --- |
| Nightly | 1 | 10 GiB |
| Hourly | 24 | 240 GiB |
| Every 15 minutes | 96 | 960 GiB |

The total keeps climbing until you free the sessions' volumes.

*Workers.* An agent that pauses for approval can occupy a worker for an hour. Remove that cost by giving scheduled agents tools that need no approval, and by writing in the run's first message that nobody is present to answer questions.

*Waiting time.* Messages from people go ahead of scheduled work. When every server is busy, a run is held for as long as 30 minutes and then begins. If the 15-minute schedule above comes due more than once during such a wait, it runs once. Where delays are common, add a server or increase `scheduler.max_concurrent_turns`.

*Runs you should expect to lose.* A temporary error such as a rate limit triggers a retry every 2 minutes for up to an hour, but the 15-minute schedule gets none, because anything more frequent than hourly is excluded. When all servers have been down, the latest missed run is the only one that starts, and it starts only if it is less than an hour late.